`inference_geos[]` filters usage to a specific geo, and its valid values are `global`, `us` and `not_available`. It works on the `inference_geo` dimension, which tracks data residency controls in `/v1/organizations/usage_report/messages` and helps verify geographic routing across an organization. Grouping uses `group_by[]=inference_geo`. A filter to `us` looks like this:

```bash
curl "https://api.anthropic.com/v1/organizations/usage_report/messages?\
starting_at=2026-02-01T00:00:00Z&\
ending_at=2026-02-08T00:00:00Z&\
inference_geos[]=us&\
group_by[]=model&\
bucket_width=1d" \
  -H "anthropic-version: 2026-10-21" \
  -H "x-api-key: $ANTHROPIC_ADMIN_KEY"
```

This is Claude Platform's legacy Usage and Cost API for Claude Console organizations; the beta Usage and Cost Analytics API is recommended for new integrations.